A self-hosted Agent Proxy is a proxy that an organization runs in its own network to carry the outbound traffic of sessions, such as Claude Tag sessions, in a self-hosted environment. It asks Anthropic how to handle the requests it checks, adds credentials for the request's host, and forwards the request from the organization's network. It is separate from the Agent Proxy that Anthropic runs for Anthropic-hosted environments. The self-hosted version is in public beta, and its documented limits should be checked before setup.